"Always on" is the API support status of Claude's multilingual support for both the Messages API and Managed Agents. Multilingual support covers processing input and generating output in most world languages that use standard Unicode characters. Because the capability is always active in both APIs, a developer does not have to enable it. Production applications should still state the target language explicitly, and the system prompt is the most reliable place for that instruction. Managed Agents is listed for this capability on the Claude API, Claude Platform on AWS, and Claude Models on Google Cloud (Anthropic managed).